The bash allowlist of the Autonomous Coding Agent Demo, in Anthropic's claude-quickstarts repository, is the list of the only shell commands that the agent is permitted to run. It has four groups. File inspection covers `ls`, `cat`, `head`, `tail`, `wc` and `grep`. Node.js covers `npm` and `node`. Version control covers `git`. Process management covers `ps`, `lsof`, `sleep` and `pkill`, with `pkill` restricted to dev processes only.